**How to approach writing command docs**

An author documenting a Claude Code slash command should expect to forget the details later and write accordingly. Examples should come ahead of explanations, and basic information ahead of detail, an ordering called progressive disclosure. Whenever the code changes, the docs should change with it, and each example should be checked to confirm that it really works. These five points are the Documentation Principles in the best practices of the plugin-dev command-development skill, found in anthropics/claude-plugins-official.